**I'm not much of a programmer. Do I need to write scripts to make a decent custom skill for Claude, and how do I get the output to look the way I want?**

Scripts are optional. Start with plain Markdown instructions in `SKILL.md`, the only file a skill requires, and bring in a script only when a particular step needs code. Anthropic's `brand-guidelines` example skill has no scripts at all.

To control what the results look like, show Claude the output you expect. Include example inputs along with the outputs they should produce, and Claude can match them. If your skill covers a report format, for instance, include a sample request and the finished report in that format.